Before rolling out Anthropic's sales plugin to twenty reps, sales director Ming Petrovic had one worry. The plugin's skills can update CRM records, draft or send email, post to chat and book meetings when asked, and Ming wanted to decide which of those actions need a person's approval.

That control lives on each connector. What a connector may do is set on the connector itself, tool by tool, with three choices: allow, ask or block. According to the plugin's `sales/CONNECTORS.md`, "The skills never go beyond those settings."

Ming can go through each connector and pick a setting per tool, for instance ask for sending email and block for anything the team should not use. The same document points to the plugin's README for recommended settings for scheduled runs.